New to an architecture firm, Amara notices that Claude at work asks her to pick a mode before each task. She would rather describe the job and let Claude handle it, but she doesn't know who at the firm can tell her whether that is possible.

Amara is looking for the unified Claude experience, in which chat and Claude Cowork share a single conversation. Her firm is on a Team plan, and on Team and Enterprise plans the unified experience is available only where **Chat and Cowork unified** is turned on. The person to ask is an Owner, one of the roles in a Claude organization. Her question is whether **Chat and Cowork unified** is turned on for her specifically, because accounts on the same plan can differ, and on Enterprise plans access can also depend on role.